**Q: How much should I worry about disk when upgrading a Docker Compose install of self-hosted Claude Managed Agents from 0.16.0? Our host is small.**

Budget room for session files. After an upgrade from 0.16.0 or earlier, the `/workspace` of each session typically remains on disk for 7 idle days, so leave free space for all of those workspaces.

On a small host, you can reduce the retention period. Set `CMA_SANDBOX_WORKSPACE_KEEP` in your `.env` file to a shorter value, for example three days:

```
CMA_SANDBOX_WORKSPACE_KEEP=3d
```